Which items a person finds useful, and which ones they would rather have filtered out, are preferences that Claude is asked to pick up over time when preparing a morning legal summary. The instruction is specific to daily briefs, one of three brief types alongside topic and incident briefs. It is listed in the general notes of the `/brief` skill in the legal plugin of Anthropic's knowledge-work-plugins repository.